# Worked example: tightening an existing "Developer" role in Claude Enterprise

An Owner on a Claude Enterprise plan has a custom role named "Developer" that is set to "Only selected" and grants Claude Code. The organization has Routines turned on. The Owner wants developers, whose role is set to "Custom," to keep Claude Code but lose cloud sessions and routines, and wants the Slack connector set to Always ask.

**Opening the role.** The Owner goes to **Organization settings > Roles** and clicks "Developer."

**Cloud sessions.** Under **Claude Code** on the Capabilities tab, Claude Code cloud sessions and Claude Code remote control are both on. This is expected: a custom role that already granted Claude Code has them enabled so that access stays the same. The Owner switches off cloud sessions and leaves remote control alone.

**Routines.** This capability, now listed as Scheduled tasks, is also on. When Routines or Computer access is on for the organization, it is turned on in custom roles that include Chat, Claude Code, Cowork, Chat and Cowork unified, or Claude in Chrome. Roles using "All capabilities" or "All generally available" include both automatically. The Owner turns it off under **Remote sessions**. Doing so also turns off scheduled tasks for Cowork in the cloud and scheduled routines in the new unified Claude experience.

**Slack.** The Connectors tab offers Always allow, Always ask (formerly Needs approval), and Blocked. One choice can cover all connectors, or it can be set per connector or per connector tool. The Owner customizes Slack only.

**Saving.** After clicking "Save role," the Owner allows up to 15 minutes and tells developers to refresh their browsers. Everyone in a group assigned to "Developer" is affected, though another role may still grant what was turned off.